The Firetiger plugin for Claude Code ships six slash commands. Together they span the observability lifecycle, beginning with setup and instrumentation and continuing to active monitoring and incident investigation:

```
/firetiger:setup
/firetiger:instrument
/firetiger:create-agent
/firetiger:monitor-deploy
/firetiger:query
/firetiger:investigate
```

Each command carries the `firetiger:` prefix and is run inside Claude Code, where the plugin connects to Firetiger's MCP-powered platform.